Suppose `rust-analyzer` is on your `PATH` but you never installed `rust-analyzer-lsp`, the code intelligence plugin that connects Claude Code to that language server. After Claude edits a file that the plugin covers, Claude Code can offer to install the missing plugin. The same holds for any language whose server binary is present while its plugin is absent. This offer arrives in a dialog titled **LSP plugin recommendation**.